Two jobs come before a Bedrock customer can use Anthropic's safeguards offering: being granted access, and setting it up. Each one goes through AWS, so a project plan that assigns either job to someone working in the Claude Console sends that person to the wrong tool. The offering in question is Enterprise Frontier Safeguards (EFS), and on Amazon Bedrock its release status is beta.